**Before I archive a session, how do I know my `tar` backup of its workspace is actually good?**

Run two checks on the copy of `/workspace` from your self-hosted Claude Managed Agents session. First, read the output of the copy and confirm that it printed no error. Second, list the archive and confirm that the files you expect are in it:

```bash
tar -tf workspace.tar
```

Here `workspace.tar` stands for whatever you named the archive. When you extract it, do so in an empty folder.

Finish these checks before you archive. You can't undo archiving, and an archived session can lose `/workspace` at the stack's next check, which can come at once.